`if not tool_results: return messages` is the completion check in Anthropic's sample Python SDK agent loop for Claude's computer use toolset (`computer_toolset_20260801`):

```python
tool_results = process_tool_calls(response)
if not tool_results:
    return messages
```

The check treats any turn with no answered calls as complete, and the `process_tool_calls` helper answers only computer use member calls. That works because the sample's `tools` array declares the computer use toolset alone. An application that also declares the bash tool or the text editor tool must dispatch their `tool_use` blocks in the same pass.